Off-cycle payments, invoice adjustments and advance eligibility each have a named tool for users who work with a Deel account through Claude. An off-cycle payment on a contract corresponds to `add_off_cycle_payment_for_contract`. Adjustments have a pair of tools, `create_invoice_adjustment` and `get_adjustments`. The eligibility check for an advance is `get_advance_eligibility_check`. The plugin that supplies all four of them is Deel, found among the plugins in the Claude marketplace.